**The oldest accounts never received credentials**

A veterinary clinic-notes product lets each clinic pay for its own Claude usage. Clinics that joined recently have tokens on file, while the first dozen have none, and the developer wants to treat both groups alike.

The product uses Linked billing, a beta feature of Claude Platform OAuth in which customers pay through their own Claude organization. The first clinics approved only `org:billing_attribution`, a deprecated scope that gives a customer no token of their own. A new approval fixes this:

1. With the Admin role, open the app's **Permissions** tab in the Claude Console, turn on `billing:attribution` under **Billing**, and turn on **Offline access**.
2. Confirm that the app has a default workspace.
3. Send each clinic through approval again with these scopes:

```
billing:attribution offline_access
```

Until a clinic approves, the product can bill it only as the operator service account, the identity that its back end authenticates as.